**Q: I kicked off a Claude Managed Agents session, then connected to the event stream, and the beginning of the run is missing. Why, and how else can I follow along?**

The SSE (server-sent events) stream delivers only events that occur after you open it, so open it before sending events. Curl's `-N` flag prevents buffering:

```bash
BASE=https://api.anthropic.com/v1
H=(-H "x-api-key: $ANTHROPIC_API_KEY" -H "anthropic-version: 2023-06-01" \
   -H "anthropic-beta: managed-agents-2026-04-01" -H "content-type: application/json")
curl -sS -N --fail-with-body "$BASE/sessions/$SESSION_ID/events/stream" "${H[@]}" -H "accept: text/event-stream"
```

There are two alternatives. Polling `GET /v1/sessions/$SESSION_ID` returns `status`, `usage` and `outcome_evaluations[]`. The full event history is at the session's `/events` path and can be filtered, as in `GET $BASE/sessions/$SESSION_ID/events?types[]=agent.tool_use`.